**How to Build the report-builder Workbook**

The report-builder skill in Anthropic's small-business plugin attaches an XLSX spreadsheet workbook to each report. Its output template gives Claude these directions for making it.

**1. Write a script.** The workbook should be generated by a script rather than assembled cell by cell. The template gives two reasons: a script is faster, and it reruns identically the next month.

**2. Lay out the tabs in the fixed order.** Owners open the first tab and often read no further, so order matters.

- Summary comes first. It presents the metrics from the chat summary, the written report that precedes the workbook, as a clean table with comparisons.
- Each metric group then gets its own tab. Examples are sales by location, AR (accounts receivable) aging and labor detail.
- Raw data goes last.

**3. Leave the raw data alone.** The final tab contains everything that was pulled, unmodified. It exists so that the owner or their accountant can check the math.

**4. Apply the formatting rules.** The template lists five that make a workbook usable:

- Make the header row bold and freeze it.
- Format currency as currency and percentages as percentages, instead of leaving raw floats.
- Give deltas, the changes against a comparison figure, their own column rather than placing them in the value cell.
- Show negative numbers in parentheses or in red, consistently.
- End every tab with a footer row that names the data's source and the pull timestamp.